An event planner reasons that since newer AI models cope well with long input, she can ask for a conference agenda, speaker invitations and a catering brief in one message. A colleague still sends such things separately, and she wonders whether that habit is obsolete.

Anthropic's guide "Best practices for prompt engineering for 2026" sides with the colleague. Even with the improved context awareness it describes in modern models, including Claude 4.x, breaking large tasks into smaller, discrete chunks remains valuable. The reason it gives is not context limits. Splitting helps the model focus on a very specific set of requirements and scope, and the guide states that a focused task with clear boundaries "consistently produces higher quality results than trying to accomplish multiple objectives in a single prompt."

The planner can write three prompts, one per deliverable, each with its own requirements.